Who created a given Managed Agents memory store on Amazon Bedrock (Claude API beta)? The returned object can answer with a caller identity, for instance one whose `type` is `"role_actor"` and which carries an IAM role `arn` and a `role_id`. If no creator was recorded, the answer is null. This information is in `created_by`. A store with no descriptive text returns an empty string, not null, in `description`.